Depending on its shape, instrument data takes one of three forms in the Allotrope Simple Model (ASM) overview that comes with the instrument-data-to-allotrope skill of Anthropic's bio-research plugin. Multi-dimensional arrays are stored as a data cube. A single number with a unit, written with `value` and `unit` keys, is a value datum. Related values grouped together, as below, make an aggregate datum:

```json
{
  "measurement-aggregate-document": {
    "measurement-document": [
      { "viable-cell-density": {"value": 2.5e6, "unit": "(cell/mL)"} },
      { "viability": {"value": 95.2, "unit": "%"} }
    ]
  }
}
```